`#security-disclosures` is the Discord channel where Model Context Protocol (MCP) maintainers escalate an actively exploited vulnerability or a severe incident, such as a compromise of the release process. A maintainer who learns of one must notify a Core Maintainer or Lead Maintainer there immediately. The notification happens while the maintainer fixes the problem, never instead of fixing it.